**Timeline of a logged call: the crm-autopilot sample scenario**

This sequence follows the log-call example for the crm-autopilot skill in Anthropic's small-business plugin. All names in it are fictional sample data.

**10:00am.** The user holds a 30-minute Google Meet titled "Acme — technical deep dive" with `sarah.lin@acme.com` and `ben.rivera@acme.com`.

**The request.** Afterward the user says "Log this call." and names no event. The skill picks the latest meeting completed within the past 24 hours. Since that pick is inferred, it checks first: "Logging the 'Acme — technical deep dive' call from 10:00am this morning — correct?" The user confirms.

**The lookups.** Both external attendees are searched for in HubSpot by email address. Sarah Lin is found. Ben Rivera is not, and before writing anything the skill announces: "Ben Rivera (ben.rivera@acme.com) isn't in HubSpot. Creating the contact and associating to the Acme Q2 Expansion deal." His new record gets `email`, `firstname: Ben`, `lastname: Rivera` and `company: Acme`, the last of these inferred from the email domain, and it is associated to the deal.

**The deal.** Sarah, the existing contact, has a single open deal, Acme Q2 Expansion. The match is therefore unambiguous, and the call is logged there.

**The report.** The closing message names Acme Q2 Expansion as the deal that received the call and gives the title with "(30 min, 10:00am)". It lists Ben Rivera as a new contact associated to the deal, warns that the call body is only a placeholder, and ends with a reference, `[HubSpot: Acme Q2 Expansion]`.